A youth outreach worker sees far more teenagers coming in for sexually transmitted infection (STI) consultations and can't tell whether this is bad news. The International Rescue Committee (IRC) met that question in its Claude Enterprise pilot. Across three health facilities, its Claude-built dashboard flagged STI consultations among people under 18 jumping from an average of 21 per month to 88, more than four times higher, since April 2025. The health team investigated. It concluded that awareness of its youth-friendly services, and access to them, had increased, so young people who previously would not have sought care were coming forward. The IRC's Kristy Crabtree said that rather than a cause for alarm, the data confirmed that the modified approach on outreach to youth was having a positive impact.